**Undoing an accidental move to the background**

Suppose you hit `←` on an empty prompt and your Claude Code session moved to the background, leaving you in agent view (research preview). Getting back to that conversation takes one press of `Esc`. A `Still starting` message means you should wait briefly and try `Esc` once more. If you meant to go elsewhere, choose another row and open it with `Enter`, or drop to the shell with two presses of `Ctrl+C`.